**Worked example: breaking the version pin for `build_wheel.py` in claude-agent-sdk-python**

Suppose a developer has edited `scripts/build_wheel.py` in the anthropics/claude-agent-sdk-python repository and wants to confirm that it still rejects a bad pin. The pin is the CLI version stored as `__cli_version__` in `src/claude_agent_sdk/_cli_version.py`. The repository's verify skill supplies the procedure.

The work happens in a sandbox made with `mktemp -d`, here called `$SB`. The developer copies in `download_cli.py`, `build_wheel.py`, `update_cli_version.py` and `_cli_version_validation.py`, then writes a sample pin:

```bash
printf '__cli_version__ = "2.1.208"\n' > $SB/repo/src/claude_agent_sdk/_cli_version.py
```

The skill's harness runs its script under `env -i` with four variables set: an isolated `HOME`, a `PATH` that begins with a directory of stub executables such as a fake `curl`, `MARKER` (the stubs' log file) and `CLAUDE_CLI_VERSION`. The harness command for the download script is:

```bash
env -i HOME=$SB/home PATH=$SB/stub:/usr/bin:/bin MARKER=$SB/m \
    CLAUDE_CLI_VERSION=2.1.208 .venv/bin/python scripts/download_cli.py
```

With a valid pin in place, `build_wheel.py --skip-sdist` reads the version and chains into that same `download_cli.py`. The developer then alters the sandbox copy of `_cli_version.py` four times: once with a moving tag, once with single quotes, once with garbage, and once by deleting it. Each variant has the same pass condition, which is a failure that occurs before any subprocess is spawned.

These four tests leave out `--cli-version <v>`, since that option bypasses the pin being tested. The skill treats it as a deliberate escape hatch, one that the release workflow does not use.